**Is document length on Claude Opus 5 just the same problem as chatty replies?**

No, treat it as its own issue. Conversational verbosity concerns what the model says in its responses. Written deliverable length concerns the files Claude Opus 5 writes to disk, such as reports, Markdown documents, and summaries, and those are often longer than on prior models. If your product includes documents authored by Claude Opus 5, add a length calibration aimed at them specifically:

```text
Match the length of written documents to what the task needs: cover the substance, but do not pad with filler sections, redundant summaries, or boilerplate.
```

The instruction sets no word count. It ties length to the needs of the task and names three kinds of padding to leave out.